A security engineer named Hana is trimming the IAM policy her game studio uses for Claude Code on Amazon Bedrock. She understands the two invoke permissions, but one line seems to merely read details about a profile, and she is tempted to delete it.

That line is `bedrock:GetInferenceProfile`, and Claude Code has a use for it. When Claude Code is pointed at an application inference profile ARN (a resource matching `arn:aws:bedrock:*:*:application-inference-profile/*`), this permission lets it resolve the ARN to the foundation model behind it. Claude Code uses that model to select the correct request shape.

Since the studio routes its models through application inference profiles, Hana keeps the action. Removing it would not break requests: Claude Code retries once with the alternate shape, which costs an extra round-trip for each new model.